# Lab session: pointing Managed Agents webhooks at a staging server

In this lab you prepare a staging environment to receive webhooks from Claude Managed Agents, meaning signed HTTPS notifications that Anthropic sends when a session or vault changes state. The receiver uses the Anthropic Python SDK.

**Before you begin.** Have a place ready to store a secret, because step 3 gives you one chance to copy it.

**Step 1: open the form.** In the Console, go to Manage -> Webhooks. All endpoint work happens on this page, including later rotation of the signing secret. No API for managing endpoints programmatically exists yet.

**Step 2: settle the URL and the event types.** Test your candidate address against three requirements: HTTPS, port 443 and a publicly resolvable hostname.

| Candidate | Result |
|---|---|
| Plain HTTP address | Fails the HTTPS requirement |
| HTTPS on port 8443 | Fails the port requirement |
| Name that resolves only on the office network | Fails the hostname requirement |

Next, subscribe to event types by their `data.type` value. Select every type that staging should exercise. If you leave out `vault_credential.refresh_failed`, events of that type are not sent to this endpoint.

**Step 3: save the signing secret.** The third field is a 32-byte secret that begins with `whsec_`. The Console displays it once, at creation.

**Step 4: give the secret to the process.** Set it as the environment variable `ANTHROPIC_WEBHOOK_SIGNING_KEY` on the staging server. The client needs no argument for it:

```python
import anthropic

client = anthropic.Anthropic()  # reads ANTHROPIC_WEBHOOK_SIGNING_KEY from env
```